A member who isn't the Primary owner, an Owner, or an Admin of a Claude organization can still view the organization's course report in Claude Academy, provided their custom role includes the Analytics permission. Members who have none of these roles and lack that permission are told that the report isn't available for their account. The menu entry appears for every signed-in user regardless of access, under the name Org reports.